Running the Claude Cookbook's MongoDB Atlas fraud-review agent in CI requires a stand-in for the human reviewer. Setting `AUTO_APPROVE` provides one: escalated cases get deterministic answers, and the seeded structuring case (`txn-review-struct`) is flipped against the agent's recommendation so that a differing human verdict is visible. Left unset, the notebook asks for approve or reject inline. In both modes the Python application first opens the Claude Managed Agents event stream and sends the pending transactions. The function that answers data-tool calls from the `HANDLERS` dict and stops at the human gate on `escalate` is `run_gate_loop`.

```python
OVERRIDE_IDS = {"txn-review-struct"}
```